**Token and cost reports marked Legacy in Claude analytics**

Tokens over time, tokens per user, USD cost over time and USD cost per user each have a `GET` endpoint under `/v1/organizations/analytics/` in the Claude API, and all four cover a date range and are marked Legacy. In that order, the final path segments are `usage_report`, `user_usage_report`, `cost_report` and `user_cost_report`. The beta Organization reference titles them Get Token Usage Over Time, Get Per-User Token Usage, Get Cost Over Time and Get Per-User Cost.